Tomas runs a small architecture studio and has installed Anthropic's HR plugin from the anthropics/knowledge-work-plugins repository. A junior drafter joins soon, and Tomas wants to know what to type to get a welcome plan started.

The plugin's onboarding skill is called with a slash command, an explicit workflow that the user invokes by name. Its usage line is:

```
/onboarding $ARGUMENTS
```

The skill's argument hint, which says what belongs after the command, is `<new hire name and role>`. Tomas therefore follows the command with the person's name and position:

```
/onboarding Priya Nair, Junior Drafter
```

The command then generates an onboarding checklist and first-week plan for that hire. Commands in the HR plugin work standalone when the user supplies the context and details, so Tomas can run it without connecting other tools.